**The `notifications/claude/channel/permission_request` handler**

`notifications/claude/channel/permission_request` is the notification Claude Code sends to a channel with permission relay when a permission dialog opens. A channel is an MCP server that pushes events into the session. Its handler for this notification is registered after the `Server` constructor and before `mcp.connect()`, where `mcp` is the server instance. Claude Code calls the handler with four fields: `request_id`, `tool_name`, `description` and `input_preview`. Channels are in research preview, and Team and Enterprise organizations must explicitly enable them.